**Returning JSON data next to content blocks from an MCP tool**

An MCP tool used with the TypeScript Agent SDK can hand back a JSON object together with its content blocks, image blocks included. The object goes in the optional `structuredContent` field, typed `Record<string, unknown>`, while the blocks go in the mandatory `content` array. Five block kinds are allowed there: text, image, audio, resource and resource link. A third field, the optional boolean `isError`, completes the shape. The type that holds all three is `CallToolResult`, defined in `@modelcontextprotocol/sdk/types.js`.

```typescript
content: Array<{ type: "text" | "image" | "audio" | "resource" | "resource_link" }>;
structuredContent?: Record<string, unknown>;
isError?: boolean;
```